The `root-cause-capa` skill in Claude for Manufacturing instructs Claude to state the shift boundary rule in the evidence appendix. That rule is the plant's own decision about which production day a cross-midnight shift belongs to. Writing it in the appendix lets the quality manager check it against what they know.